# Deciding whether a tool needs an MCP App

MCP Apps let a Model Context Protocol (MCP) server return an interactive HTML interface that renders directly in the chat. Five kinds of task suit them well, and the questions below match a task to one of those kinds.

**Does the user need to explore complex data?** Asked to "show me sales by region," a text reply might list numbers. An MCP App can draw an interactive map, and the user clicks a region to drill down, hovers for details and toggles between metrics without sending another prompt.

**Are there many settings that depend on one another?** Setting up a deployment involves dozens of interdependent choices. An MCP App puts them all on one form with validation and defaults, which replaces a string of questions such as "Which region?", "What instance size?" and "Enable autoscaling?"

**Is the content rich media?** Words describe a PDF, a 3D model or a set of generated images poorly. An MCP App embeds the viewer itself in the conversation, with pan, zoom and rotate.

**Does the information keep changing?** Live metrics, logs and system status need continuous updates. An MCP App holds a persistent connection and refreshes its display as the data changes, so nobody has to ask "what's the status now?"

**Does the user work through items one at a time?** Approving expense reports, reviewing code changes and triaging issues follow this pattern. An MCP App supplies navigation controls, action buttons and state that persists across interactions.

A yes to any of these questions points to an MCP App. When a use case gains nothing from living inside the conversation, a regular web app might be simpler.